An analytics engineer at a bike-rental company has a list of table chores for the week. He must build a new table, fold last night's corrected records into an existing one, remove some bad rows, do routine upkeep, and check what a table looked like before a faulty load.

All of these fall under what the Oracle AI Data Platform Workbench Engineer Agent calls the lifecycle. This plugin, made by Oracle for Claude Code, runs the lifecycle of the Spark/Delta lakehouse in Oracle AI Data Platform (AIDP) Workbench. Its listing names the statements `CREATE`, `INSERT`, `UPDATE`, `DELETE` and `MERGE`, the operations `OPTIMIZE` and `VACUUM`, and time-travel.

His list maps onto those directly: `CREATE` for the new table, `MERGE` for the corrections, `DELETE` for the bad rows, `OPTIMIZE` and `VACUUM` for upkeep, and time-travel for the earlier view. He asks for each in natural language.